**Keeping chats, projects and roles when moving to Claude Enterprise**

A company on the Claude Team plan that wants its conversations, projects, shared content, memberships and roles to survive the move to Enterprise should not start over in a fresh organization. A brand new Enterprise organization requires building the whole setup from scratch. Anthropic's recommendation is to keep the current Team organization and upgrade it to Enterprise. That route preserves the data, but only some of the settings from the Team plan come along.